A startup founder has copied an example ticket bot into her company's own codebase. Setup generated a small file of IDs, and the example's version control skips it. She wonders whether her team should leave it out as well.

The file is `claude-lock.json`, which `ant apply` writes in the Linear × Claude Managed Agents quickstart. It records the IDs of the agent and environment that the command created, and the Linear bridge reads those IDs from it. The anthropics/claude-quickstarts repository ignores the file for a reason particular to that repository: every reader creates their own resources.

Her case is different. The quickstart's README says, "In a project of your own, commit it." Since the code now lives in her company's project, she follows that advice and commits `claude-lock.json`.